At a company building a recipe and meal-planning platform, the MCP server team has sketched a separate code path for requests from customers' agents. They assume the server must parse some Anthropic-specific credential on each tool call.

That extra path is unnecessary. Claude Managed Agents obtains access through workload authorization grants, a beta feature available by request. The grant, a short-lived JWT identifying an agent and its organization, goes to the token endpoint of the company's OAuth authorization server. That server verifies it and issues a bearer access token whose audience is restricted to the requested `resource` value. The MCP server then validates this access token as it would any other. The team keeps its existing token validation and puts the grant-specific work, such as the issuer, signature and replay checks, in the authorization server.